Sakura maintains an open-source charting library in a public repository. She edited three files while sitting on the default branch and expected Claude to commit them on its way to opening a pull request, as it does in her private work projects. Her edits stayed uncommitted.

The command she used is Claude Code's `/ship`, which opens a pull request if the branch has none and has Claude review the change and work on feedback and failing checks. `/ship` can often commit uncommitted work, but it doesn't commit in a public repository.

In this repository, Sakura prepares the change herself. She moves to a branch other than the default branch, commits her edits there, and only then types `/ship` in her Claude Code session. She also looks inside the files for secrets first, because `/ship` checks only file names, such as `.env`.